**Design note: prompt caching for a report-analysis assistant built on Claude with Amazon Bedrock**

**Context.** Users load a long report and ask Claude a series of questions about it. The assistant keeps the conversation going across turns, so it combines the patterns that typically benefit from prompt caching: it is a chatbot, a document analysis tool, and a system that maintains conversation context.

**What repeats.** Every request in a session resends three pieces of content:

- the system prompt that sets up the assistant
- the large report under analysis
- the conversation history so far

These are the same kinds of text that commonly recur across requests in AI applications generally.

**Problem.** A follow-up request carries the earlier message, Claude's previous response, and the user's new message. Without caching, Claude has already dropped the work it did on the earlier message, so it redoes the identical preprocessing on the report at each turn. A user who asks six questions causes the same report to be processed six times.

**Decision.** Use prompt caching. The feature reuses computational work from previous requests, which speeds up Claude's responses and lowers the cost of generating text.

**Expected effect.** Requests that draw on cached content run faster and cost less. In this assistant, those are the follow-up questions, where the system prompt, the report and the earlier turns have all been sent before.